Two engineers at a solar-installation firm disagree in a pull request. One has flattened the upload of their site-survey instructions so that `SKILL.md` sits at the top level. The other fears the files will end up somewhere different once stored.

For a custom Agent Skill, the answer depends on the `skills-2025-10-02` beta header. Requests to the Skills API that omit the header may place `SKILL.md` at the root of the upload. Requests that still send it must keep all files inside a top-level directory whose name matches the Skill's `name`.

The second engineer's worry is unfounded, because the stored paths come out the same under either layout. The flattened upload is fine provided the firm's upload code no longer sends the header.